# Troubleshooting: 400 errors caused by the `thinking` field

**Symptom.** A raw HTTP request to the Claude Messages API (`https://api.anthropic.com/v1/messages`) fails with status 400, and its body contains a `thinking` object, the field that configures extended thinking. Compare the model name and the contents of `thinking` against the cases below.

**The body contains `budget_tokens`.** This parameter no longer exists on Fable and Mythos 5, 5.1 and 5.2, on Opus 4.7 and later, or on Sonnet 5 and later, and these models return a 400 when it is sent. Replace the object with `{"type": "adaptive"}`. Code that worked on Opus 4.6 or Sonnet 4.6 can carry the parameter, since it is deprecated on those two models and not removed.

**The body disables thinking on Claude Opus 5.6, Claude Sonnet 5.6 or Claude Opus 5.5.** Thinking cannot be switched off on these three models. Lowering the effort does not help, because `{"type": "disabled"}` is rejected at every effort level. Delete the `thinking` field or send `{"type": "adaptive"}`; the two are equivalent.

**The body disables thinking on Claude Opus 5.** Look at `output_config.effort`. Claude Opus 5 accepts `{"type": "disabled"}` when effort is `high` or lower, and returns a 400 when it is `xhigh` or `max`. Either reduce the effort to `high` or below, or stop disabling thinking.

**A related check for older models.** Models that predate Opus 4.6 and Sonnet 4.6 do use a budget, and its value has to be 1024 or more and less than `max_tokens`. This fragment satisfies both rules:

```json
{
  "max_tokens": 16000,
  "thinking": {"type": "enabled", "budget_tokens": 1024}
}
```

A budget of 16000 in that body would break the second rule, since it equals `max_tokens`.